Suppose a greenhouse grower's automation is editing watering schedules in a desktop irrigation program. Claude asks for a click, some typing and a screen capture in one turn. The click works, the typing throws an error, and the capture never runs. The developer needs to report three different outcomes.

In the computer use toolset (`computer_toolset_20260801`) on the Messages API, such a group is a batch action. The successful click gets its normal result. The failed `type` gets `is_error: true` plus text describing what went wrong. Each later action gets `is_error: true` and this exact wording:

```json
{
  "type": "tool_result",
  "tool_use_id": "toolu_01Xf5W1sD8Q9aBcJ7kLmN2pQ",
  "toolset_name": "computer",
  "is_error": true,
  "content": "Not executed: an earlier computer action in this turn failed."
}
```

Claude Opus 5.6 reads what succeeded, failed and was skipped, then replans next turn. The browser use tool has its own halt text.